**I'm assuming that once the Abacum plugin is connected, Claude can read everything our company has in Abacum. Is that how it works?**

No. The Abacum plugin's listing in the Claude marketplace states that "Claude can only reach what your Abacum user can see." Anything hidden from your own Abacum account is out of Claude's reach too. Within that limit, the listing says that the plugin gives Claude governed access to your actuals, budgets, forecasts and scenarios. It also covers the model logic behind every number, meaning the logic of the planning model that produces a figure, so Claude has access to more than the final values.